Five values cover the message types for Zoom Meeting SDK chat in the partner-built Zoom plugin's Windows example. A message for everyone uses `SDKChatMessageType_To_All`, and a private message uses `SDKChatMessageType_To_Individual`. Addressing a webinar panelist calls for `SDKChatMessageType_To_Individual_Panelist`, while the waiting room is reached with `SDKChatMessageType_To_WaitingRoomUsers`. The remaining value, `SDKChatMessageType_To_None`, stands for an invalid type. Together they make up the enum named `SDKChatMessageType`.

```cpp
builder->SetMessageType(SDKChatMessageType_To_Individual);
```